**Design note: mirroring user profile enforcement state**

*Goal:* keep a local record of which Claude API user profiles have an open enforcement action, meaning a restriction or ban opened by Anthropic. The design plans for the user profile events of organization webhooks (beta), which Anthropic doesn't send because delivery isn't live.

**The profile is the authority, and events are prompts to read it.** A profile already shows a change by the time its event goes out, while the events themselves can be late or shuffled. On either event type, the service calls `GET /v1/user_profiles/{id}` with `data.id` and stores what comes back. In Go the call is `client.UserProfiles.Get()`, and operators can run `ant user-profiles retrieve` from the CLI. A `404` removes the local record, because it means the profile was deleted.

**Events leave gaps.** No opened event exists for actions that predate endpoint registration or the start of delivery for the organization. Deleting a profile closes its actions without a resolved event, since that event covers only Anthropic resolving an action or `expires_at` passing. For the first gap, an initial sweep lists profiles with `enforcement_status[]=restricted` and `enforcement_status[]=banned`.

**The sweep ends on `next_page`.** Short or empty pages can appear mid-list, so the loop's only exit condition is `next_page` being `null`.

**Older betas stay out of the client.** Sending `user-profiles-2026-09-04` or an earlier user profiles beta in `anthropic-beta` breaks both paths. Retrieved profiles arrive without `enforcement_status` and `enforcement_actions`, and the sweep's filter fails with a `400`. Dropping that beta restores the fields.